Winding down a seasonal gift-finder chatbot means tearing out one Claude resource that was marked as safe from deletion. The developer would like to finish in a single pipeline run, flipping the safeguard and deleting the block together.

The Anthropic Terraform provider requires these as separate steps. The safeguard is deletion protection, and turning it off needs an apply of its own. First she makes only this change and applies it:

```hcl
deletion_protection = false
```

Then she destroys the resource in a later run.

The same sequence covers replacement, with one more step at the end. After the protected resource has been replaced, put the setting back and apply once more:

```hcl
deletion_protection = true
```

If the resource is an agent, note that destroying or replacing it permanently archives its deployments, which the plan doesn't show.